**Converting a direct Claude API Workspace URL for Anthropic-managed Google Cloud**

Moving a Workspace creation call from `https://api.anthropic.com/v1/organizations/workspaces` to Google Cloud (Anthropic managed) takes two edits to the URL. First, replace `api.anthropic.com` with `claude.googleapis.com`. Second, insert `/v1/projects/<Google Cloud project>/locations/global/claudeOrganization/invoke` between the host and the existing path. Keep `/v1/organizations/workspaces` at the end exactly as it was.

```
https://claude.googleapis.com/v1/projects/<Google Cloud project>/locations/global/claudeOrganization/invoke/v1/organizations/workspaces
```

The edited address calls the same operation as before, the Claude API's Create Workspace.